**Q: When a user clicks an old conversation in my app, I assumed I'd have to start the agent up again just to display what was said. Is that right? It seems wasteful.**

That step isn't needed. The Claude Agent SDK's session management functions, available in the Python package `claude-agent-sdk` from v0.1.51, can read a stored session's messages back into your UI without spawning the agent. The conversation already exists as a JSONL transcript on disk, so showing it is a read operation. The function for this is `get_session_messages()`, which reconstructs the message chain from the transcript and returns the user and assistant turns in order, ready for your main view.